Two days before a release, a product owner wants to see only the most important hand-run tests out of a long library. Scrolling through everything would take her the afternoon, so she asks what she can narrow the list by.

The testdino-manual-tests skill, found in the TestDino plugin of the anthropics/claude-plugins-community GitHub repository, lists eleven common filters taken from the TestDino docs: search, suite, status, priority, severity, type, layer, behavior, automation status, tags, and flaky flag.

Priority and severity match her question most closely, and suite would limit the list to one group of cases. A colleague deciding what to automate next might look at automation status, while someone chasing unreliable tests has the flaky flag. The skill's tool for listing cases is `list_manual_test_cases`, and `get_manual_test_case` is its other tool for inspecting existing cases.